**Minimal manifests to get the Azure identity env vars into an AKS pod that calls the Claude API?**

With workload identity enabled on the Azure Kubernetes Service (AKS) cluster, you need an annotated ServiceAccount plus a pod that carries the label and runs as that account:

```yaml
apiVersion: v1
kind: ServiceAccount
metadata:
  name: claude-inference
  namespace: inference
  annotations:
    azure.workload.identity/client-id: <IDENTITY_CLIENT_ID>
---
apiVersion: v1
kind: Pod
metadata:
  name: inference-worker
  namespace: inference
  labels:
    azure.workload.identity/use: "true"
spec:
  serviceAccountName: claude-inference
  containers:
    - name: app
      image: your-registry/inference-worker:latest
```

When both conditions hold, the `azure-workload-identity` webhook injects `AZURE_FEDERATED_TOKEN_FILE`, `AZURE_CLIENT_ID` and `AZURE_TENANT_ID`. It takes `AZURE_CLIENT_ID` from the annotation, whose value is the user-assigned managed identity's Client ID. These variables support Entra Workload Identity, through which the pod gets the Microsoft Entra token it presents to Anthropic.